**Seeing an organization plugin's shares from Rust**

A developer who wants the shares recorded for a particular organization plugin needs `GET /v1/organizations/plugins/{plugin_id}/shares`, where `{plugin_id}` identifies the plugin. In the Anthropic Rust SDK, the result comes back as `Page<BetaPluginShare>` once the call is awaited. Listing is the only operation this beta resource provides: the method takes a `ShareListParams` value and is written `list`, on `client.beta().organization().plugins().shares()`.

```rust
// share_params: ShareListParams; returns Page<BetaPluginShare>
client.beta().organization().plugins().shares().list(share_params).await
```